**Fields left to fill in after `name` and `match`**

*My Claude federation rule for an AWS role has a name and a match block so far. What else does a typical one carry?*

An example Workload Identity Federation rule for an IAM role sets five more fields. `issuer_id` references the federation issuer you registered for AWS STS. `target` names the Anthropic service account the role maps to. The remaining three give the workspace, the OAuth scope, and the token lifetime in seconds:

```json
{
  "name": "prod-inference",
  "issuer_id": "fdis_...",
  "match": {
    "subject_prefix": "arn:aws:iam::123456789012:role/inference-worker",
    "audience": "https://api.anthropic.com"
  },
  "target": { "type": "service_account", "service_account_id": "svac_..." },
  "workspace_id": "wrkspc_...",
  "oauth_scope": "workspace:developer",
  "token_lifetime_seconds": 600
}
```

Replace the `fdis_...`, `svac_...`, and `wrkspc_...` placeholders with your own IDs. The values apply in both the Claude Console wizard and the Admin API.